Opus 4.5 / 4.6, Sonnet 4.0 / 4.5 and Haiku 4.5 deserve a test when they run as older Amazon Bedrock deployments and an application wants tool input streamed without buffering. Such deployments have responded with a 400 to the tool field that enables this, `eager_input_streaming`. The remedy is conditional: when the 400 appears, remove the field from requests to that deployment. Amazon Bedrock as a platform does support the field for all Claude models, so the error points to the older deployment and not to Bedrock in general.